The session exists, its ID is printed in the console, and the developer of a ticket-resale site's maintenance tool cannot find where to type the actual request. She wants the assistant to look over the login code.

A Claude Managed Agents session receives user input as an event. In the Java SDK, she builds a `BetaManagedAgentsUserMessageEventParams` holding the text, adds it to an `EventSendParams`, and passes that with the session ID to `client.beta().sessions().events().send`:

```java
import com.anthropic.models.beta.sessions.events.BetaManagedAgentsUserMessageEventParams;
import com.anthropic.models.beta.sessions.events.EventSendParams;

client.beta().sessions().events().send(session.id(), EventSendParams.builder()
    .addEvent(BetaManagedAgentsUserMessageEventParams.builder()
        .addTextContent("Review the auth module")
        .build())
    .build());
```

Order matters here. The session's event stream should already be open when this call runs, since a stream carries only events that occur after it opens. She opens it with `client.beta().sessions().events().streamStreaming(session.id())` and sends second.